Grace, a researcher who works in Python, is compiling facts about companies into a spreadsheet. She wants each agent run to give back a dictionary with known keys and is unsure how to ask for that.

The Python Claude Agent SDK offers structured outputs for this. Grace imports `query`, `ClaudeAgentOptions` and `ResultMessage` from `claude_agent_sdk`, passes her JSON Schema through `output_format`, and loops over the messages with `async for`:

```python
import asyncio
from claude_agent_sdk import query, ClaudeAgentOptions, ResultMessage

schema = {
    "type": "object",
    "properties": {"company_name": {"type": "string"}},
    "required": ["company_name"],
}

async def main():
    try:
        async for message in query(
            prompt="Research Anthropic and provide key company information",
            options=ClaudeAgentOptions(
                output_format={"type": "json_schema", "schema": schema}
            ),
        ):
            if (
                isinstance(message, ResultMessage)
                and not message.is_error
                and message.structured_output
            ):
                print(message.structured_output)
    except Exception as error:
        print(f"Session ended with an error: {error}")

asyncio.run(main())
```

She keeps the `try`/`except` because a single-shot `query()` raises after yielding an error result.